Dictation in the Claude apps is meant for moments when a user would rather talk than type. According to Anthropic's article of November 20, 2025, it is available on both mobile and desktop. The same article described voice mode, which offers natural conversations with Claude, as a mobile feature, whereas dictation was listed for the two platforms.